**`last_error` and `last_error_at`**

`last_error` and `last_error_at` in `delivery_health.traces` record the message and time of the most recent failed span delivery to a Claude API telemetry destination (an organization's registered OpenTelemetry endpoint). The two always change together. They aren't cleared when a later delivery succeeds, so a non-null `last_error` doesn't by itself show that deliveries are still failing. Compare the timestamps instead: when `last_success_at` is later than `last_error_at`, a delivery has succeeded since that failure.